**"Iterate and refine" with Claude's GitHub integration**

"Iterate and refine" is a recommended habit for working with GitHub repository content in a Claude project, which is a workspace where a set of chats share the same background documents. It means asking follow-up questions whenever Claude's initial response needs clarification. After the GitHub integration has added files and folders from your repository to the project's knowledge, you ask about the code, read the answer, and continue with further questions on whatever is unclear.